**Q: I pictured Claude Code running on my host and only shipping its commands into the sandbox or VM. Is that how the isolation setups work?**

No. In the hardened deployment setups built on the sandbox runtime, a Docker container, gVisor, or a virtual machine, Claude Code itself runs inside the isolation boundary. The same goes for an application you build with the Agent SDK: the application lives in the sandbox, container, or VM. The security controls of each technology then limit what the agent is able to reach from within that boundary.